Zero data retention and HIPAA eligibility are both unavailable for one kind of Messages API call: a request in which Claude is given Anthropic's sandbox for running code. Data in the sandbox container can remain stored for as long as 30 days. The feature in question is the code execution tool, and the affected endpoint is `/v1/messages` whenever the `code_execution` tool is part of the request. Its status under each of the two data handling categories is "Not eligible."